# How to test an unpublished plugin in Claude Code

Plugin authors can try a plugin before publishing it by loading it for a single session. Claude Code has two repeatable `claude` flags for this, `--plugin-dir` and `--plugin-url`, and neither installs anything. These steps use `--plugin-dir` for a plugin on your own machine.

**1. Start a session with the plugin.** The flag accepts a directory, a `.zip` archive, or a folder that holds several plugins. One flag carries one path, so a second path needs a second flag.

```bash
claude --plugin-dir ./my-plugin --plugin-dir ./other.zip
```

**2. Edit and reload.** Plugin files edited on disk after the session started are pending changes. Type `/reload-plugins` in the session to apply them without restarting.

**3. Confirm what is loaded.** A plugin loaded by either flag is called a session-only plugin. `claude plugin list` includes it only if the same flag comes before the subcommand:

```bash
claude --plugin-dir ./my-plugin plugin list
```

Look for `<name>@inline` below a heading that starts with `Session-only plugins`. With `--json`, the plugin's `scope` is `session`.

**4. Account for an installed version.** You may already have a plugin of the same name installed. For this session Claude Code uses your session-only copy and skips the installed one. The installed copy wins in two situations: managed settings lock that plugin name, or you turned off the session-only copy with this command:

```bash
claude plugin disable <name>@inline
```